**Claude for filtering user posts: is that a thing?**

*Forum app. Need to screen what people submit. Any guidance from Anthropic?*

Screening submissions falls under content moderation, and Claude can be used for it. Claude can perform both content filtering and general content moderation. Anthropic treats this as one of the common use cases for Claude Platform and has an in-depth production guide named "Content moderation." That guide covers techniques and best practices for using Claude in this role, so it is the one to read before you design the screening step for your forum. It belongs to a set of five use case guides, alongside ticket routing, customer support agents, legal summarization, and commerce agents.